A supplier quality engineer is writing up four rejected lots, and each one failed a different kind of rule. She needs to know where each rule is kept and how precisely to point at it. The ncr-writeup skill in Anthropic's Claude for Manufacturing plugin answers both questions, using the word locator for the exact position inside a document.

- A customer drawing lives in the M365 document library. Its locator is the page, view or datum, and the feature.
- An internal specification lives in M365 controlled documents. Its locator is the section number.
- A standard clause comes from the standards the plant is certified to, captured in `## Plant context`. Its locator is the clause number, for example AS9100 8.5.1.
- A customer purchase-order requirement lives in the ERP or the PO document. Its locator is the flowed-down line.